**Code review: the browser script of an MCP App dice view**

An MCP App is interactive UI that an MCP server renders inside a Claude conversation. This JavaScript was submitted for the HTML of a `roll_dice` view built with the MCP Apps SDK. The helper `show` draws a tool result, and `$` looks up an element by ID.

```html
<script type="module">
  import { App } from "https://unpkg.com/@modelcontextprotocol/ext-apps@1.7.5/dist/src/app-with-deps.js";
  const app = new App({ name: "Dice View", version: "1.0.0" });
  let lastArgs = { sides: 6, count: 1 };
  await app.connect();
  app.ontoolinput = ({ arguments: args }) => { if (args) lastArgs = { ...lastArgs, ...args }; };
  app.ontoolresult = show;
  $("again").onclick = async () => show(await app.callServerTool({ name: "roll_dice", arguments: lastArgs }));
</script>
```

**Blocking: move `connect()` to the end.** That call is the handshake with the host. `ontoolinput` receives the tool's `arguments`, and `ontoolresult` is where the host pushes the result. Both must be assigned first so that the first tool-input and tool-result notifications aren't missed.

**Approved: the button handler.** `app.callServerTool` runs the server tool again through the host, and its return value goes straight to `show`.

**Approved with a condition: the import.** Ordinary markup plus one module script that loads `App` from a CDN avoids a bundler. The URL pins `1.7.5`, so any change to the installed `@modelcontextprotocol/ext-apps` version has to be mirrored in it.

**Check on the server: the sandbox policy.** The frame runs only inline scripts and scripts from its own origin by default. The UI resource therefore needs this entry, or the import is blocked:

```js
_meta: { ui: { csp: { resourceDomains: ['https://unpkg.com'] } } },
```

**Before production:** serve the client script from your own origin or bundle it into the HTML, and list only that origin in `resourceDomains`.